A podcast show-notes service is preparing to move from Claude Sonnet 4.6 to Claude Opus 5.6, and its engineer wants an escape hatch: if summaries suffer, send the old fixed reasoning allowance again.

On the Claude API that hatch is closed. The old setting is extended thinking, requested with `thinking.type` set to `"enabled"` and a `budget_tokens` amount. Claude 4.7 and later models, including Claude Opus 5.6, return a 400 error for `"enabled"`, so the move to adaptive thinking is one-way on them and has no rollback.

The request for Claude Opus 5.6 should drop `budget_tokens`, set `thinking.type` to `"adaptive"`, and control depth with `output_config.effort`. Before moving traffic, the engineer runs a sample of real episodes and compares answer quality, latency and `usage.output_tokens_details.thinking_tokens` with the earlier results.